**Which fields come back for tonight's race?**

A sailing club volunteer named Tomasz wants wind and temperature for the next few time slots on the club's notice screen. He has built the weather server from the Model Context Protocol (MCP) tutorial and needs to know what the `get_forecast` tool hands his code.

The tutorial, written for the Python MCP SDK 2.4.0 or higher and Python 3.11 or higher, describes the result with two Pydantic models. `Forecast` holds the latitude, the longitude and a list of periods ordered soonest first, so the first item is the nearest one. Each `Period` has a label such as Tonight or Tuesday, a whole-number temperature, its unit (F or C), wind speed, wind direction and a prose forecast. Wind speed is a string, such as "10 to 15 mph".

```python
from pydantic import BaseModel, Field

class Period(BaseModel):
    """One period of a forecast."""

    name: str = Field(description="Label for the period, e.g. Tonight or Tuesday")
    temperature: int = Field(description="Forecast temperature")
    temperature_unit: str = Field(description="Unit of the temperature, F or C")
    wind_speed: str = Field(description="Wind speed, e.g. 10 to 15 mph")
    wind_direction: str = Field(description="Wind direction as a compass point")
    detailed_forecast: str = Field(description="Prose description of the period")


class Forecast(BaseModel):
    """The forecast for a location."""

    latitude: float = Field(description="Latitude the forecast is for")
    longitude: float = Field(description="Longitude the forecast is for")
    periods: list[Period] = Field(description="The forecast periods, soonest first")
```